# Design note: shared names in Claude Approvals policy files

Claude Approvals policy files (`.claude/approvals.yml`) can draw on definitions kept in the config repository, the repository that holds the organization policy. This note sets conventions for using them.

**Locals.** A local is a named definition in a policy file. To use one in several repositories, define it in the organization's policy file and merge that change. Repository policy files then write `"@name"`.

**Custom classifiers.** A classifier supplies a result that a rule's condition can read. A shared one is saved in the config repository under `.claude/classifiers/<name>/` and merged there first. Other repositories refer to it as `org/<name>`.

**Deletion order.** Approvals refuses a policy file that refers to a shared local or classifier that has been deleted. Strip the references from every repository, and delete the definition last.

**Naming people.** On one GitHub host, logins and teams take no prefix. A file shared across hosts lists each of them once per host, using `github:` for github.com and the hostname elsewhere:

```yaml
[github:acme/security, acme.ghe.com:corp/security]
```

Bots other than `bot:claude` and `bot:github-actions` put the host first, for example `github:bot:renovate`.

**Count limits.** Approvals refuses a file that goes over any of the following, so check them when lists grow:

- Ten teams in one list, or in all the sets of one `seats` (the key that says who has to approve)
- Eight sets in one `seats`, and 16 sets under `resolution`
- A value of 16 for a numeric `seats` or for a set's `count`
- Eight names under one `use`
- Sixteen custom classifiers named in the file, and 32 different classifier runs that it asks for